A shopping assistant is non-promptable on Claude Platform for as long as what it returns is catalog listings. The classification changes to promptable if the assistant also returns Claude's unrestricted replies alongside those listings. Promptable and non-promptable are the two classes for offerings built on Claude, and they depend on what end customers can do. Keeping the listings on screen does not preserve the non-promptable status once unrestricted replies appear with them.